November 2024 was when David Soria Parra and Justin Spahr-Summers, backed by Anthropic, released as open source a protocol for linking language models to outside systems. The aim, according to Anthropic, was that the whole AI ecosystem could benefit from it. They had based its design on the Language Server Protocol, and what they released was the Model Context Protocol (MCP).